Offering Claude login from both a connector and a product does not take two registrations. The connector in Claude and the developer's app or website share the same registration, which comes with a client ID. In Sign in with Claude, a beta Claude Platform feature, this shared registration is a single OAuth app that the developer sets up for the product.